**I have my own code style quirks and a few tooling shortcuts that I want Claude Code to respect in every repo I touch. Where do those go so my teammates aren't affected?**

Put them in your user instructions, the CLAUDE.md file at `~/.claude/CLAUDE.md`. If you have set `CLAUDE_CONFIG_DIR`, the file is the `CLAUDE.md` inside the directory you set there. A CLAUDE.md file is plain-text markdown that Claude Code reads at the start of every session, and the user-level one holds personal preferences for all of your projects. It applies only to you, so teammates are unaffected. Code styling preferences and personal tooling shortcuts are exactly the kind of content it is meant for.